**How to disable a workload identity federation rule for one workspace with curl**

These steps use the Claude API's Remove Federation Rule Workspace endpoint, which turns off a workload identity federation rule for a single workspace.

1. **Get an OAuth access token with the `org:admin` scope.** Run `ant auth login --scope org:admin`, or obtain the token through a workload identity federation rule. An Admin API key will not work here.

2. **Collect the two IDs.** The URL needs the ID of the federation rule (path parameter `federation_rule_id`) and the ID of the workspace to disable it for (path parameter `workspace_id`). Both are strings. Put them in the shell variables `FEDERATION_RULE_ID` and `WORKSPACE_ID`.

3. **Send the DELETE request.**

```bash
curl https://api.anthropic.com/v1/organizations/federation_rules/$FEDERATION_RULE_ID/workspaces/$WORKSPACE_ID \
    -X DELETE \
    -H 'anthropic-version: 2026-10-21' \
    -H "Authorization: Bearer $ANTHROPIC_API_KEY"
```

Despite its name, the variable `ANTHROPIC_API_KEY` must hold the OAuth token from step 1 in this command. The `anthropic-version` header is optional, and the example sets it to `2026-10-21`.

4. **Read the result.** On success the API answers with status 200 and an object whose `type` is `"federation_rule_workspace_deleted"`. Its `federation_rule_id` is the tagged ID of the rule, and its `workspace_id` is the tagged ID of the workspace you named in the request, so you can compare both with what you meant to send.

This procedure covers rules whose `oauth_scope` is `workspace:developer` or `workspace:inference`. If the rule has some other scope, you may need a Console session to manage it.